The `client.beta.agents.create` call below uses the Python SDK to create an agent named "Coding Assistant" on `claude-opus-5-6` in Claude Managed Agents (beta). Its `tools` list includes `agent_toolset_20260401`, which enables the built-in tools by default, and a single `configs` entry turns `web_fetch` off. The agent keeps the other built-in tools, with `web_search` unavailable if it runs on Amazon Bedrock.

```python
agent = client.beta.agents.create(
    name="Coding Assistant",
    model="claude-opus-5-6",
    tools=[
        {
            "type": "agent_toolset_20260401",
            "configs": [
                {"name": "web_fetch", "enabled": False},
            ],
        },
    ],
)
```